A real-estate listings site written in Go collects property descriptions from agents and passes them to Claude. Its developer has each description as a readable stream, and he was about to hand-build a multipart form body so that the upload would carry a name and a type.

The Anthropic Go SDK already covers this in its Files API support (`client.Files`, no beta header, SDK 1.65.0 or later). The `File` field of `anthropic.FileUploadParams` takes an `io.Reader`. The helper `anthropic.File()` wraps the reader with a filename and a content type for the multipart encoding. Its arguments come in the order reader, filename, content type:

```go
meta, err := client.Files.Upload(ctx, anthropic.FileUploadParams{
    File: anthropic.File(f, "upload_me.txt", "text/plain"),
})
```

In this snippet `f` is the reader, `"upload_me.txt"` is the filename, and `"text/plain"` is the content type.